**`setups` in the claude-for-manufacturing geometry estimate**

`setups` is a list of objects in the geometry estimate contract of the claude-for-manufacturing plugin, with the behavior "Degrades" rather than "Required". Each entry has four fields: `setup_seq`, `faces` (which faces are reached), `fixture_note` and `machine_class`. The `machine_class` value is a class taken from `### Machining data` in the Plant context. When the Plant context lacks that heading, the class is given as named.